To handle busy periods, a survey-analysis dashboard falls back from Claude Sonnet 5.5 to Claude Opus 5. The primary path works, but each fallback call dies with a 400 error from the Claude API:

```text
"thinking.type.between_tools" is not supported for this model.
```

The fallback code reuses the primary request body, including `"thinking": {"type": "between_tools"}`. Only Claude Sonnet 5.5 accepts that thinking type, and other models return this error.

The remedy is to send a thinking type that the target model accepts. For Claude Opus 5, turning thinking off means this, at `high` effort or lower:

```json
"thinking": {"type": "disabled"}
```

The developer should pick the `thinking` value together with the model ID whenever the dashboard switches models, so that `between_tools` goes to `claude-sonnet-5-5` alone.